Two minutes into subscribing, the developer of a sheet-music search tool is staring at a banner that says **Sign-up in progress** and wonders whether to close the tab and start over.

He should stay on the page. Sign-up for Claude Platform on AWS takes a few minutes because AWS is handling the AWS Marketplace subscription on his behalf, and it redirects him automatically when that finishes.

The full sequence in the AWS Console is short:

1. Open the **Claude Platform on AWS** service page.
2. Click **Sign up**.
3. Review Anthropic's End User License Agreement, the AWS Privacy Notice, and the AWS Customer Agreement, then select the agreement checkbox.
4. Click **Continue** and wait on the banner.

The redirect leads to `platform.claude.com/partner-signup`, where Anthropic organization setup begins.